**Q: I'm new to this. What context setup should I start with for a Claude agent that clicks through apps for a long time?**

Anthropic's May 13, 2026 computer and browser use article suggests a three-layer default for long-running computer use agents:

1. **Cache breakpoints**, the markers used for prompt caching: one on the stable prefix and three on trailing tool results, cleared and re-placed each turn.
2. **A cache-aware rolling buffer** with `keep_n = 3` and `interval = 25`. It keeps the 3 most recent screenshots and replaces older ones with placeholders in batches of 25.
3. **Server-side compaction** (beta), which summarizes the conversation, triggered around 150k input tokens with a custom prompt, plus a client-side truncation pass so the client and server views stay aligned.